**Oral exam: four answers about EFS customer-owned storage, with the examiner's comments**

The topic is customer-owned storage on Amazon S3, a feature of the Enterprise Frontier Safeguards (EFS) beta that keeps a workspace's Sealed Safety Data in the customer's bucket.

**1. What is an External Storage?**
Candidate: "The S3 bucket, as the Admin API names it."
Comment: Incorrect. It is Anthropic's record of the bucket. The bucket is a separate thing that the customer creates in their own cloud account.

**2. Can the whole setup be scripted?**
Candidate: "Most of it. The Admin API registers, checks and attaches the bucket, which helps with scripts or many workspaces."
Comment: Correct but incomplete. Name the exception: the setup file comes from the Claude Console, and an Organization Admin gets it.

**3. Where in the Claude Console does that file come from?**
Candidate: "The **Connect storage** dialog, which also tests the setup. After the test passes, the bucket can be used in a workspace."
Comment: Full marks for both jobs of the dialog and for the order.

**4. Which action ties a bucket to an organization?**
Candidate: "Using it in a workspace for the first time."
Comment: Right idea, but be exact. First use is selecting the bucket for a workspace and saving, creating a workspace with it, or, in the API, the first attach request that succeeds. The tie covers the bucket, its name, its key and its roles. Treat it as permanent, and don't plan on another Anthropic organization using any of those four for customer-owned storage.